**How many tries does a Claude Managed Agents outcome get? Can I set it to 50?**

Fifty is over the limit. The `max_iterations` field on the `user.define_outcome` event, which starts an outcome in Claude Managed Agents (beta, header `managed-agents-2026-04-01`), has a maximum of 20. The field is optional, and leaving it out gives the default of 3.

An outcome is a target end result with a rubric, and the agent iterates until it succeeds or runs out of iterations. This Python event dictionary asks for the highest allowed value, with `RUBRIC` holding the markdown criteria:

```python
event = {
    "type": "user.define_outcome",
    "description": "Build a DCF model for Costco in .xlsx",
    "rubric": {"type": "text", "content": RUBRIC},
    "max_iterations": 20,
}
```